**Where does the repo URL go? I assumed it was part of the agent definition in Claude Managed Agents, next to the model and tools.**

It goes on the session. The agent definition declares the model, tools and MCP servers, while a GitHub repository is mounted when you call `client.beta.sessions.create`, as a `github_repository` entry in `resources`. In TypeScript:

```ts
const session = await client.beta.sessions.create({
  agent: agent.id,
  environment_id: envId,
  vault_ids: [vaultId],
  resources: [
    {
      type: 'github_repository',
      url: 'https://github.com/owner/repo',
      authorization_token: process.env.GITHUB_TOKEN,
      checkout: { type: 'branch', name: 'main' },
    },
  ],
});
```

`agent` takes the ID of the agent you created, and `environment_id` names the container configuration. `vault_ids` attaches the vault holding the GitHub MCP OAuth credential, which is distinct from `authorization_token`, the repo clone token. Here `checkout` selects the `main` branch.